**Can I simply delete the `ce-plugins-2026-09-01` header from my Plugins API requests now?**

Yes, with one requirement: a request without that header must include a valid `anthropic-version` header. The Plugins API left beta on December 14, 2026 and stopped requiring `ce-plugins-2026-09-01`. Claude Enterprise organizations use this API to inventory their plugins, publish new versions from their own pipelines, and control who can use each plugin.

Removing the header also changes one part of the response. Without it, `content_scan.reason` values use underscores in place of hyphens, such as `credential_exposure` for `credential-exposure`. Add `anthropic-version` if your requests lack it, and check any code that compares those values.